Up to 30 seconds can pass between events when you stream structured outputs or strict tool use from Claude Sonnet 5.6 through the Messages API. The output is delivered in bigger pieces, so increase any short idle timeout. A stream may also leave a tool call incomplete and can then close with an `error` event. An incomplete call should be dropped, neither executed nor returned to the API. You can identify one by its missing `content_block_stop` event.